The built-in GitHub connector in Claude Desktop on 3P runs a server that holds on to the proxy the app resolved when that server started. After the device changes networks, the server still has the earlier proxy, so the connector's tools can fail. Quitting Claude Desktop and reopening it fixes the problem.